`CLAUDE_CODE_MAX_RETRIES` sets the maximum number of times Claude Code retries an API request. It defaults to `10` and is capped at `15`; the cap doesn't apply when `CLAUDE_CODE_RETRY_WATCHDOG` is set on Claude Code v2.1.199 or later. Each retry receives its own `API_TIMEOUT_MS` window, which is the time an attempt can wait for response headers. In the Python Agent SDK, supply this environment variable as a string in `ClaudeAgentOptions.env`.

```python
from claude_agent_sdk import ClaudeAgentOptions

options = ClaudeAgentOptions(env={"CLAUDE_CODE_MAX_RETRIES": "2"})
```